A crash report lands for a podcast archive's question box: the renderer expects every piece of the reply to have supporting references, and it fails on a fragment that has none.

That fragment is normal. When a model such as `claude-opus-5-6` answers from `search_result` blocks (passages you supply with citations enabled) on the Claude Messages API, the assistant's `content` is split into several `text` blocks. Blocks drawing on a search result carry a `citations` array, and connecting text can lack the field altogether:

```json
[
  {"type": "text", "text": "According to the show notes, "},
  {
    "type": "text",
    "text": "the lighthouse interview is in episode 14.",
    "citations": [
      {
        "type": "search_result_location",
        "cited_text": "Episode 14 features the lighthouse interview.",
        "source": "kb://episode-14",
        "title": "Episode 14 Notes",
        "search_result_index": 0,
        "start_block_index": 0,
        "end_block_index": 1
      }
    ]
  }
]
```

The renderer should walk through all blocks in order, print each `text`, and treat `citations` as optional.